No email campaign gets sent or scheduled by Claude, and nothing gets deleted by Claude on the user's behalf: these are the two commitments stated for one marketplace connection that otherwise lets Claude read campaign data and create drafts. The commitments come from the Claude marketplace listing for Brevo, the plugin that links a user's Brevo account to Claude.